If a Google Data Studio report is stale, runs slowly, or is limited by quota, the diagnosis can proceed by separating out source lag, caching, query cost and chart load. Data Studio Skills - Automations.app, a plugin in the Claude marketplace, contains a skill that works this way, and its name is `data-studio-freshness-and-performance`.